**Does the pre-meeting skill stop to ask before it pulls each system's data?**

No. The `/pre-meeting` skill in Anthropic's Claude for Financial Advisors plugin, which builds a prep document for a client review meeting, tells Claude that no question should ask permission to gather. Claude reads from the connected CRM, portfolio, planning and other systems without checking first. Questions that come before the document is written are reserved for facts only the advisor holds, such as which household the review covers and over what timeframe when those are missing. Gathering is treated differently from saving: the advisor is still asked to agree before a portfolio is saved to the analytics platform, and before a report is run on a report-only portfolio system.